When reconciling charges for replayed reasoning on a preserved-thinking Claude model, ask whether each failing thinking block actually reached the model. Removed blocks cost nothing, whether a history edit, a model switch or a different account caused the removal. Blocks that failed the prefix check but were delivered unchanged are billed. The Messages API records the outcome in `input_transformations` when the request carries the beta header `thinking-binding-controls-2026-08-01`: the free, removed case has type `thinking_dropped`, and the billed, delivered case has type `thinking_mismatch_allowed`.